# Recipe: report that a Safety Case found no violation

**Use it when** your team has read the flagged messages in a Safety Case from Anthropic and concluded that the Safety Case as a whole involved no violation.

**You need** the Safety Cases API (beta, part of the Compliance API), the Python SDK, the Safety Case's ID, and, on Claude Platform, a Console Admin API key with access to the API in `ANTHROPIC_ADMIN_KEY`.

**Before you run it,** confirm that the investigation is complete. Clearing a Safety Case is as final as confirming a violation: the response closes the Safety Case, and you can't change it if a colleague turns up something new afterward.

```python
import os
import anthropic

client = anthropic.Anthropic(api_key=os.environ["ANTHROPIC_ADMIN_KEY"])

case = client.beta.compliance.review.cases.respond(
    "rvc_01Hq3Zt8KpWv5NcR2yLbXs7D",
    determination="no_violation",
)

print(case.status.type)
```

**Why the call is so short.** A respond request has three fields, and only `determination` is needed every time. `policy_categories` becomes mandatory when `determination` is `violation`, which isn't the case here. `verdicts`, the list for judging messages separately, is always optional.

**Variation.** Code that builds every request with the same arguments can pass `policy_categories=[]`. With `no_violation`, an empty list is accepted just as an omitted field is.

**If you never see the result.** Suppose the process crashes after sending the request and you can't tell whether it arrived. Run the identical call again. When the first attempt was received, the repeat returns 200 and leaves everything as it was, so the retry does no harm. Keep the content of the retry the same as the original, since the guarantee covers only the same response.